# Worked Example: A Research Agent for Competitive Analysis

To show how Claude's building blocks combine, Anthropic's "Skills explained" guide (March 5, 2026) assembles a research agent. Its comparison table says what each block is best for: Projects for centralized context, the Model Context Protocol (MCP) for data access, Skills for specialized expertise, subagents for specialized tasks and prompts for quick requests. The first three steps of the example use the first three blocks.

**Step 1: centralize context.** A Project is a workspace with its own knowledge base. This one is named "Competitive Intelligence" and holds industry reports and market analyses, competitor product documentation, customer feedback from the CRM and previous research summaries. Its project instructions read:

> Analyze competitors through the lens of our product strategy. Focus on differentiation opportunities and emerging market trends. Present findings with specific evidence and actionable recommendations.

**Step 2: open up data access.** MCP servers, which expose data and capabilities to Claude, are enabled for Google Drive (shared research documents), GitHub (competitor open-source repositories) and web search (real-time market information).

**Step 3: add expertise.** A Skill is a folder of instructions and resources that Claude loads when relevant, and here it is called "competitive-analysis". The sample text describes the Google Drive of a made-up company, Meridian Tech, listing its top-level folders and file naming conventions. It directs Claude to begin broadly and narrow with folder context and keywords, to target document owners, to favor documents from the last 6 months for current strategy, and to seek "source of truth" files marked final or approved.